**Telling MCP Tunnels where your MCP servers are**

*I've got the default values.yaml for the MCP Tunnels Helm chart. Will the gateway find our MCP servers by itself, or do I list them somewhere?*

You list them. Edit `values.yaml` and add at least one route under `gateway.config.routes`. A route maps a subdomain prefix to an upstream MCP server URL, meaning the address of a server in your private network.

This matters because of how MCP Tunnels, currently in private beta, delivers Claude's requests. The MCP Gateway, the Anthropic-provided component you deploy, sends each request to the correct MCP server based on its subdomain, and the routes define that mapping. The servers you name must be ones the gateway can reach.